The nextflow-development skill's troubleshooting reference, included in Anthropic's bio-research plugin, recommends these settings when the nf-core Sarek pipeline runs out of memory on whole-genome sequencing (WGS) data:

```bash
--max_memory '128.GB' --max_cpus 16
```

For GPU issues with DeepVariant in Sarek, it advises ensuring that the NVIDIA Docker runtime is configured, or else using CPU mode, which is slower.